**What return type should my computer use handlers have?**

Annotating Python code for `computer_toolset_20260801` on the Claude API. Is `str` enough?

**Answer:** Not for every member. A computer `tool_result` accepts either a plain string or a list of content blocks as `content`. Click and typing handlers can return strings in the form "clicked at (x, y)" or "typed: text". The `screenshot` member answers with a list that holds an `image` block:

```python
def screenshot_content(png_base64):
    # png_base64: the captured screen as base64-encoded PNG
    return [
        {
            "type": "image",
            "source": {
                "type": "base64",
                "media_type": "image/png",
                "data": png_base64,
            },
        }
    ]
```

That list can be annotated as `list[ImageBlockParam]`. Size the capture before returning it: the API doesn't downscale these images, and it rejects an oversized `tool_result` image with a validation error.